`$client->beta->environments->archive()` turns a Claude Managed Agents environment read-only while letting the sessions that already exist continue. It is the gentler of two retirement calls in the beta namespace of the Claude PHP SDK. The other, `$client->beta->environments->delete()`, works only if no session references the environment. Each takes the environment's ID, a value beginning with `env_`.

```php
// Read-only from now on; existing sessions continue
$client->beta->environments->archive($environment->id);

// Allowed only when no sessions reference it
$client->beta->environments->delete($environment->id);
```